**Q: What does `clear_at` do on a system message? I saw it in a coworker's Claude agent code.**

**A:** It makes the message turn-scoped. On the Claude API, a turn-scoped system message is an instruction that Claude follows only until the next user message arrives. It goes into the `messages` array as an entry of its own. In Python:

```python
REMINDER = (
    "The user hasn't heard from you in a while: "
    "say in a few words what you're doing, then continue."
)
messages.append(
    {"role": "system", "content": REMINDER, "clear_at": "next_user_message"}
)
```

Your coworker is probably using it to ask a tool-calling agent for a status update. Requests like this go through `client.beta.messages.create` with the beta `mid-conversation-system-clear-at-2026-08-21` in `betas`, as in Anthropic's example on `claude-opus-5-6`.